# Decision guide: getting rid of a Claude Tag Bundle credential

A Bundle credential in Claude Tag gives access to hosts. Where to act on one depends on the goal and on how the Claude API responds.

**You want Claude Tag to stop using the credential.** Call Delete Bundle Credential, a beta endpoint in the Claude API's organization Claude Tag API: `DELETE /v1/organizations/claude_tag/bundles/{bundle_id}/credentials/{credential_id}`. It removes the credential together with the host access it granted. Allow about a minute, which is the window within which Claude Tag stops sending it.

**You might want the credential back.** Hold off on the call. The deletion is permanent and has no undo.

**You want the secret itself to stop working.** Go to the service that the secret belongs to. The delete call does not revoke anything there, so it does not meet this goal alone.

**The API answered HTTP 400 with `credential_read_only`.** Move to claude.ai. This code marks a read-only credential, meaning one that is changed in claude.ai.

**The API answered HTTP 403 with `claude_tag_credentials_not_enabled`.** Ask an organization owner. Bundle Credentials are not enabled for the organization, and an owner can delete the credential in claude.ai.

| Situation | Where to act |
|---|---|
| Remove the credential and its host access | Delete Bundle Credential endpoint |
| Revoke the secret | The service itself |
| `credential_read_only` (400) | claude.ai |
| `claude_tag_credentials_not_enabled` (403) | claude.ai, by an organization owner |